At a fintech company, Dana is moving from engineering into product management while Luis takes over her coding work. All ten of the company's seats that include Claude Code are taken, and the team lead has no budget for an eleventh.

The company is on a legacy Claude Enterprise plan with **Chat** and **Chat + Claude Code** seats. The "No seat assigned" option, which removes access while keeping someone in the organization, frees a seat so the two can trade. An Admin or above does this in Organization settings > Members:

1. Set Dana, currently on Chat + Claude Code, to "No seat assigned." One Chat + Claude Code seat is now free.
2. Set Luis, currently on Chat, to "Chat + Claude Code." He takes the freed seat.
3. Set Dana to "Chat."

No additional seat is purchased.